**Q: Set `otlpAuthMode` to `inference-credential`. Users authenticate with an AWS profile. Telemetry arrives with no auth header. Bug?**

That is expected behavior in Claude Desktop on 3P (third-party deployments). The `inference-credential` mode sends a user's bearer-token inference credential to your OpenTelemetry collector, but some credentials are never sent. An AWS profile is one example, and a Google credentials file and a Claude Console sign-in are others. With those, telemetry exports without the header.

Use `otlpHeadersHelper` instead, the key that names a helper script printing collector headers as JSON. Where the credential does get sent, the collector must accept it as issued. The mode is also meant only for a collector that you operate, since the credential can make model requests as the user.